No `pushMessages` call follows an edit to a tool result in TypeScript, because the Claude API SDK's beta tool runner automatically appends two things: the assistant message and the tool response in its mutated state. An edit such as adding `cache_control` for prompt caching is therefore a plain assignment on a `tool_result` block. Guard it by confirming that the stop reason is `"tool_use"` and the response's `content` is not a string. The response comes from `await runner.generateToolResponse()`.

```typescript
for await (const message of runner) {
  if (message.stop_reason === "tool_use") {
    const response = await runner.generateToolResponse();
    if (response && typeof response.content !== "string") {
      for (const block of response.content) {
        if (block.type === "tool_result") {
          block.cache_control = { type: "ephemeral" };
        }
      }
    }
  }
  console.log(message.content);
}
```